**Decision guide: matching a request to a skill in Email Marketing for GoHighLevel**

Email Marketing for GoHighLevel, a MakeBox plugin in the Claude marketplace, splits its work into skills, each described by what it does and when to use it. This guide covers four of them.

**The request is for a new email.** A newsletter, an announcement or an offer email calls for `write-email-campaign`. It supplies the subject lines, the preview text and the body, and shows the result as it looks in the inbox. Saving the email as a draft campaign in GoHighLevel comes after approval.

**The request concerns a template.** When someone asks for their email templates or says "save this as a template," the match is `manage-email-templates`. It can list the email templates held in GoHighLevel, save an email as a new template, or change a template's text, subject or name.

**The request sets campaigns side by side.** With two or more campaigns in question, `compare-email-campaigns` weighs them by opens, clicks, unsubscribes and bounces. According to its description, it also says honestly whether the difference between them means something.

**The request is not about email campaigns.** Reading or changing another part of GoHighLevel falls to `more-gohighlevel-tools`, which also shows everything MakeBox can do there. Its description says to use it when no other installed skill fits.